**Q: I'm comparing two models on the same Claude Managed Agents agent using per-session overrides, and I want both runs at the same effort level. Anything to watch for?**

Set the level explicitly in each override. A `model` value in `agent_with_overrides` (the form that changes an agent's configuration for one session) replaces the agent's `model` object in full. The `effort` stored on the agent isn't carried over, and an override without `effort` runs at the default effort level of the model it names, which may not be the level you configured.

To control it, pass `model` as an object and put `effort` inside that object. Choose a level that both models support, because a level the model doesn't support returns a 400 error.